**Q: Anthropic has a GitHub repo of Agent SDK apps. Can I just fork one and ship it to my customers?**

No. The `anthropics/claude-agent-sdk-demos` repository holds demo applications written by Anthropic, and they come with an explicit warning: they are intended for local development only and should not be deployed to production or used at scale.

The repository exists to show different ways of building AI-powered applications with the Claude Agent SDK. It has several separate demos, among them an email assistant, a multi-agent research system, a chat UI and a resume generator. Run them on your own machine and read their code to see how the SDK is used, but don't put the demos themselves in front of customers.